The `github_repository` resource and the `environment_variable` credential both depend on server setup in self-hosted Claude Managed Agents. Until Git repositories are set up, no session can be created with a `github_repository` resource. Until environment variable credentials are set up, no `environment_variable` credential can be created. MCP servers follow the same pattern: before that feature is set up, an agent that names an MCP server can't be saved.